"Who holds the plan?" is the question that sorts the options for multi-step work in the Claude Agent SDK. If the plan sits in the context of one Claude agent that does everything, the approach is a single agent. If Claude still carries the plan but hands pieces to workers, the approach is subagents. Once the plan moves into a script run by the Claude Code runtime, it is a dynamic workflow, the third option, available from Python in `claude-agent-sdk` 0.2.90 and later.